# Questions and answers: "Skip all approvals" mode in Claude Desktop on 3P

**What turns the mode on?**
The managed-configuration key `skipApprovalsEnabled` allows it. The key is a boolean, arrived in version 20.3155.0 of Claude Desktop on 3P (third-party mode), and is off by default.

**What does Claude stop asking about?**
Within tasks, Claude uses tools, edits files and fetches web pages with no approval request. Working this way can put organizational data at risk.

**Does it override tool restrictions?**
No. A blocked tool is still blocked, and a tool that an administrator set to `ask` still prompts the user.

**Does it change Code sessions?**
Code sessions do not use this key.

**Why does Claude in Chrome still ask about websites?**
Two further conditions apply there. Claude in Chrome stops asking about most websites only when `autoModeEnabled` is `true` and the model supports Auto mode, the mode where Claude decides which actions need approval. If either condition is unmet, the website prompts remain.

**The key is `true`, yet the mode is off. Why?**
Two other settings can each turn it off. One is the app's own `disableBypassPermissionsMode` key. The other is a ban on bypass mode in Claude Code's managed settings.

**How does an administrator end the mode in tasks that are open now?**
By writing the key explicitly as `false`:

```json
{ "skipApprovalsEnabled": false }
```